**Instructor's checklist: preparing attendees for a hands-on Claude API workshop**

Send these steps to attendees a few days ahead, so that nobody spends the first exercise sorting out an unfunded account.

**Step 1. Set expectations about cost.** State plainly in the invitation that the Claude API has no free tier and no trial that people can start by themselves. Registering an account is not enough preparation, because new accounts arrive without free credits.

**Step 2. Ask attendees to check their Claude subscription.** A Claude Max, Ultra, or Team plan includes monthly API credits. Attendees on one of those three plans can claim the included credits and use them to get started, which takes the place of a purchase.

**Step 3. Direct everyone else to buy credits.** Credits are sold in the Claude Console, and the minimum purchase is $5 USD. Put that number in the invitation so that attendees who need spending approval know the lowest figure to request.

**Step 4. Handle company evaluators separately.** Some attendees may be there to assess the Claude API for enterprise use. They have a third route, which is to ask Anthropic's sales team about a trial at claude.com/contact-sales. This route is a conversation with sales rather than a sign-up option, so those attendees should make contact before the workshop date.

**Step 5. Collect one answer per person.** Have each attendee reply with the route they took: purchased credits, claimed credits from a Max, Ultra, or Team plan, or contacted sales about an enterprise trial. Follow up with anyone who reports only that they created an account.